Code that relies on dynamic filtering, where Claude narrows search results with code before they enter its context window, cannot carry that behavior over to two platforms. On Microsoft Foundry (hosted on Azure) and on Claude Models on Google Cloud (Google managed), searching works in Messages API requests with any model, but without the filtering step. The tool version to use on either one is the basic web search tool, `web_search_20250305`.